Doppel's engineers code with agents daily, according to Anthropic's case study of the social engineering defense company. Many of them divide the work between two models, using Claude Fable for planning and Claude Opus for execution. They also rely on Claude for code review and for code security. Some of the agents Doppel runs are built on the Claude Agent SDK.